Priya is writing a desktop note-taking app that connects to a Model Context Protocol (MCP) server. She wants the server to tell her app when something changes, and she is unsure what the opening message must contain. In MCP specification version 2026-07-28, a client opens a long-lived notification channel with a `subscriptions/listen` request. Its params, typed `SubscriptionsListenRequestParams`, have two required fields. The first is `_meta`, a `RequestMetaObject`. The second is `notifications`, a `SubscriptionFilter` that names the notifications the client opts in to on this stream. Priya's request needs both:

```json
{
  "jsonrpc": "2.0",
  "id": "listen-1",
  "method": "subscriptions/listen",
  "params": {
    "_meta": {
      "io.modelcontextprotocol/protocolVersion": "2026-07-28",
      "io.modelcontextprotocol/clientInfo": { "name": "ExampleClient", "version": "1.0.0" },
      "io.modelcontextprotocol/clientCapabilities": {}
    },
    "notifications": { "promptsListChanged": true }
  }
}
```

The server MUST NOT send her any notification type that the filter does not request.